**Annotated access request: "Please send me an API key for Claude"**

A request this short reaches many Claude Platform administrators, and it leaves three questions open.

*First, which APIs will the code use?* Claude Platform has two kinds of API key, each named for its main job. The Developer API key works with the APIs that call Claude, such as Messages, Files, and Managed Agents. The Admin API key works with the APIs that manage an organization and report on it, such as the Admin API and the Compliance API. Someone who wants to send messages needs the Developer kind, because an Admin API key is unable to call Claude. The requester's plain "API key" is probably correct as written: the Claude Console uses that shorter name for a Developer API key, and it lists those keys on the **API keys** page.

*Second, which type of Developer API key?* There is more than one type. Personal keys and service account keys are two of them. A service account is a named identity in the organization that isn't a person.

*Third, does the code need a key at all?* An API key is a secret that someone creates and that the code sends with every request. Server-side code may be able to avoid holding one. Ask whether the host hands the code a signed token that says what the workload is. If it does, Workload Identity Federation (WIF) lets the code call the Claude API with short-lived tokens. If the host issues no such token, a Developer API key is the right credential.

A complete version of the request reads: "My service calls the Messages API from a server that has no identity provider, so I need a Developer API key."